# Pull request description: automated cost pass on our repository-assistant agent

**Scope.** This change prepares our Python agent on the Claude API for a cost search in Claude Code.

**Step 1: profile.** We run the Claude API skill's `/claude-api cost-optimize` before any search. It shows where tokens go and applies levers in order, caching first. In Anthropic's tau2-bench retail test on earlier models, its cache breakpoints cut cost per task while the pass rate fell by less than the spread between identical runs.

**Step 2: confirm caching works.** Prompt caching is faster and costs no quality. Anthropic saw 83% to 86% savings on a small triage agent, where latency-neutral input trimming then took off 21% to 26% more, and a 4.8 to 7.2 factor on a research agent. We log the share of input served from cache for each `client.messages.create` response:

```python
usage = response.usage
reads = usage.cache_read_input_tokens or 0
other = usage.input_tokens + (usage.cache_creation_input_tokens or 0)
print(f"cache-read share: {reads / (reads + other):.0%}")
```

**Step 3: defer tools.** The agent attaches a GitHub MCP server. Deferring such a toolset with tool search saved 20% in Anthropic's tests, and 45% with 500 definitions attached. Latency was neutral, accuracy stayed in the same range, and tools a task never needs carry no quality cost.

**Step 4: search.** `/claude-api hillclimb` runs from the directory holding our evaluation.

**Reviewer checks before step 4:**

- A held-out split exists that the search cannot read. Adoption is decided there, which catches changes tuned to seen tasks.
- The baseline has been repeated before any change. Anthropic's identical runs differed by several tasks, so the adoption gate needs that noise bar.